A team calling Claude through Converse on Amazon Bedrock's bedrock-runtime cannot add system instructions partway through the message list; on bedrock-runtime, InvokeModel is the only route. The feature in question is mid-conversation system messages, where a message with `role` `"system"` is appended to `messages`. Its status is stable there through InvokeModel, and also on Microsoft Foundry, Claude Platform on AWS, Amazon Bedrock, the Claude API, and the Anthropic managed and Google managed versions of Claude Models on Google Cloud.